`client.beta.messages.create` in the Anthropic Python SDK accepts the arguments of the beta MCP connector, which attaches a remote Model Context Protocol (MCP) server to a Messages API request. A toolset holding only `type` and `mcp_server_name` enables every tool of the server with default configuration. This call uses `claude-opus-5-6` and passes `mcp-client-2025-11-20` in `betas`:

```python
client = anthropic.Anthropic()

response = client.beta.messages.create(
    model="claude-opus-5-6",
    max_tokens=1000,
    messages=[{"role": "user", "content": "What tools do you have available?"}],
    mcp_servers=[
        {
            "type": "url",
            "url": "https://example-server.modelcontextprotocol.io/sse",
            "name": "example-mcp",
            "authorization_token": "YOUR_TOKEN",
        }
    ],
    tools=[{"type": "mcp_toolset", "mcp_server_name": "example-mcp"}],
    betas=["mcp-client-2025-11-20"],
)

print(response)
```